**Q: Writing an integration test in Python. How would I assert that a Claude Opus 5.6 request really was served from the US?**

Request US inference, then check what the Messages API reports back. The response's `usage` object carries an `inference_geo` field, alongside `input_tokens` and `output_tokens`, that tells you where inference actually ran.

```python
client = anthropic.Anthropic()

response = client.messages.create(
    model="claude-opus-5-6",
    max_tokens=1024,
    inference_geo="us",
    messages=[{"role": "user", "content": "Reply with a one-line greeting."}],
)

assert response.usage.inference_geo == "us"
```

The name appears twice with different jobs. As an argument to `client.messages.create`, `inference_geo="us"` restricts inference to US-based infrastructure. As `response.usage.inference_geo`, it is the API's record of the geography that handled the request.